Clips of 4, 8 or 12 seconds that are cinematic, made as a single shot and driven by audio quality have their own row in the decision tree of the QuickDesign CLI skill for Claude. That row carries a condition, "only on explicit user opt-in", so Claude does not take this route on its own. Once the user has asked for it, the model is Sora 2, and Claude opens the card `models/sora2-i2v.md` for guidance.